**"Isn't that for technical people?"**

Denise has worked in HR at a logistics company for twenty years. She assumes Claude is meant for programmers, and she also worries that using it means handing over decisions that she is better placed to make.

Claude, Anthropic's AI assistant, applies across roles, including sales, marketing, finance, HR, legal, research, and beyond. It is designed to be a collaborator, not a replacement, and the best results come when the user brings expertise, context, and judgment to the conversation. Denise's experience is therefore what makes the collaboration work. A simple way to begin is to pick one recurring task from this week, such as drafting an email, summarizing meeting notes, or analyzing a spreadsheet. She tells Claude what she knows about the situation, reads the result critically, and iterates until it suits her needs.